**Managed authorization and servers reached through an MCP tunnel**

Some MCP server URLs cannot use enterprise managed authorization (auto-connect), and a server reached through an MCP tunnel is one example. The refusal can show up in either mode: Claude-issued auth ("claude"), or IdP-managed auth ("sso"), in which the organization's identity provider is the issuer of the identity assertion. None of the other listed refused-assertion reason codes extends to the second mode. In the Claude Compliance API feed (`GET /v1/compliance/activities`), the `mcp_server_managed_auth_token_exchanged` activity marks this case with the `error_subtype` "connector_on_tunnel".

```json
{
  "managed_auth_mode": "sso",
  "error_type": "identity_assertion_refused",
  "error_subtype": "connector_on_tunnel"
}
```